An energy utility's developer is writing a timeline of the credentials that Claude uses from Slack. One deletion event names no credential and carries a `rule_id` that the developer doesn't recognize, so the row has no label.

It is a Claude Tag rule event in the Activity Feed, where a rule is either a domain entry or the hosts and paths that get a Bundle credential. It can be traced in steps:

1. Find the `ccr_agent_proxy_rule_created` event with the same `rule_id`, if the feed recorded one.
2. Read its `injected_credential_id`. A domain entry's event leaves that field unset.
3. Look for a later `ccr_agent_proxy_credential_rotated` event with that ID in `previous_credential_id`. If one exists, the credential's new `id` is in that event's `credential_id`.

The Claude Tag API is in beta and available to Claude Enterprise organizations only.